Attaching or detaching a bucket for Enterprise Frontier Safeguards (EFS, beta) customer-owned storage is a workspace request that sets `inference_data_privacy`, and on such requests neither the `ant` CLI nor Anthropic SDKs (Python, TypeScript and C# included) supply the beta header. External Storage requests, which concern Anthropic's record of the bucket, get `anthropic-beta: efs-2026-10-01` automatically. The credential and `anthropic-version` need no manual handling in either case. For those workspace requests, hand `efs-2026-10-01` to the SDK, or give it to the CLI through the `--beta` option:

```bash
--beta efs-2026-10-01
```